The Learning goal row in the teacher guide of Anthropic's `k12-check-for-understanding` skill, part of the `anthropics/k12-teacher-skills` repository, is two sentences of one thought each, under about 30 words. Claude is told to make the first say what a student who has this can do, in the form "Students can …" and scoped to the confirmed focus of the check. The second says how that ability shows up in these items. The wording "students understand [standard]" is ruled out.